**Q: If Claude audits my eval with the eval-audit-and-sweep skill, I assume it hands back a list of verdicts on what I got wrong?**

No, that is not the intended framing. The audit guide of the eval-audit-and-sweep skill, part of Anthropic's anthropics/cwc-workshops repository, writes its checks as declarative instructions to Claude, but it says the report to the human should be framed as observations and suggestions. The stated reason is that the eval's author almost always has context that justifies choices an outsider would flag. A final part of the guide, titled "Reporting findings to the user", covers how Claude should communicate what the audit finds.